Drawing on the shared screen is open to both roles in a Zoom Cobrowse SDK session, the customer and the agent, according to the zoom-cobrowse-sdk skill in the partner-built Zoom plugin of anthropics/knowledge-work-plugins. Each role has its own switch in the settings object. The customer's ability to draw is enabled by `allowCustomerAnnotation: true`, while the agent's is enabled by `allowAgentAnnotation: true`.

```javascript
const settings = {
  allowAgentAnnotation: true,
  allowCustomerAnnotation: true
};
```